**"Transfer to a human only when asked": a reverted edit**

"Transfer to a human only when asked" was a prompt edit proposed during Anthropic's first `hillclimb` search (a Claude API skill command) on tau2-bench retail, September 6, 2026, when the agent was Claude Sonnet 5 at `low` effort. The edit repaired the 3 cases it was aimed at. It also broke 10 others, through a generic "say what you can and can't do" template. The score came to 71.9%, so the search rejected the edit and reverted it.